The nested field `group.type` succeeded the flat `group_type` field in Anthropic's Admin API when Claude API version `2026-10-21` was released. Three kinds of returned data were affected:

1. organization rate-limit entries
2. workspace rate-limit entries
3. the response to setting a workspace's rate limits

None of them returns `group_type` under that version, so callers read `type` inside `group` in its place.